Requests in Claude Code that fail with an expired profile login error after a Claude Console sign-in without an API key mean that the sign-in itself has ended. Signing in again fixes it. Up to that point no manual renewal is needed, since Claude Code automatically refreshes the OAuth token held in the Anthropic profile. That profile comes from the keyless Console sign-in, available in v2.1.242 or later.